`wslInheritsWindowsSettings` is a policy key for Claude Code, available since version 2.1.118. It concerns WSL on Windows. Through this key, Claude Code running in WSL can inherit the managed settings that are defined on the Windows side of the machine. The inheritance runs from Windows-side managed settings into WSL.